**Does a Claude Code plugin still work after a failed move into the cache?**

After an install fails to move files into the plugin cache, check the error's wording about the old copy. If it contains `The previously installed copy was moved back`, your existing version survives. Phrases such as `had to be removed first`, `was not moved back`, or `could not be moved back` mean you need a successful install before that version is present again. When nothing is said about an old copy, there never was one and the version isn't installed. All of these belong to the Claude Code message `Could not move the new copy of this plugin version into <path>`.